**If a ready-made connector already exists for my tool, Claude uses that before building anything, right?**

Yes. In the build-connector skill of Anthropic's Small Business plugin, an existing Claude connector or MCP server is always the first choice, on two conditions: it exists in the Claude connector directory (or the MCP registry), and it covers the need. The skill gives three reasons. Someone else maintains it, it survives changes to the vendor's API, and there is nothing custom to break. The work involved is small: install it, authenticate, and verify its scope. According to the skill, that usually takes minutes.